`SearchResultBlockParam`, `TextBlockParam`, `ToolResultBlockParam` and `MessageParam` all come from `anthropic.types` in the Anthropic Python SDK. For a Claude search tool, they nest: text blocks go inside search results, and the list of search results becomes a tool result's `content`. Below, `tool_use` is the tool call block from Claude's Messages API response.

```python
from anthropic.types import (
    MessageParam,
    TextBlockParam,
    SearchResultBlockParam,
    ToolResultBlockParam,
)

results = [
    SearchResultBlockParam(
        type="search_result",
        source="https://docs.company.com/troubleshooting",
        title="Troubleshooting Guide",
        content=[TextBlockParam(type="text", text="Check the configuration settings first.")],
        citations={"enabled": True},
    )
]

block = ToolResultBlockParam(type="tool_result", tool_use_id=tool_use.id, content=results)
```